Headless machines and VMs get a manual sign-in path: with `FHIR_AUTH_MODE=manual`, the SMART login hands back a sign-in URL, and the user completes it by pasting the callback URL into `connect_complete({callback_url})`. Desktops get an automatic path, in which the browser opens and a listener waits on `localhost:53682/53683`. Either way the flow is SMART standalone PKCE (Proof Key for Code Exchange), started by an argument-free `connect()` that takes `FHIR_BASE_URL` and `FHIR_CLIENT_ID` from env in the anthropics/healthcare server mcp-server-fhir.